Lazy AI CEO Peter Szalontay made two claims about his company in Anthropic's case study. On what it had achieved, he said, "Today, we've made it possible for anyone to create and deploy full stack web applications." On its direction, he said, "We're leading the way towards more creative coding experiences, more powerful LLM abilities and community features that make building software fun for all." LLM stands for large language model; Lazy AI's platform uses Claude.